Windsor.ai for Social Media is described in its Claude marketplace listing as "a focused workspace for organic social." It connects a user's accounts on Instagram, Facebook, TikTok, YouTube, LinkedIn, Threads and Google Business Profile. The stated purpose of linking these accounts is to let the user compare three things across channels: reach, engagement and follower growth.